# Reference card: defaults and exceptions for Managed Agents in TypeScript

Several choices in a Claude Managed Agents project have a normal answer and a narrow exception. The table covers the `@anthropic-ai/sdk` package (installed with `npm install @anthropic-ai/sdk`, default import `Anthropic`), whose `client.beta.environments`, `client.beta.agents` and `client.beta.sessions` namespaces expose the feature.

| Choice | Normal answer | Exception |
|---|---|---|
| Credentials | `new Anthropic()` | `new Anthropic({ apiKey: "your-api-key" })`, only to inject a specific key |
| Provisioning agents and environments | Version-controlled files synced with `ant apply` | `client.beta.agents.create` and `client.beta.environments.create`, when it must be done in code |
| Source of `model`, `system`, `tools` | The agent object | The `agent_with_overrides` form of `agent`, for one session |

**Credentials.** The argument-free constructor resolves `ANTHROPIC_API_KEY`, `ANTHROPIC_AUTH_TOKEN` or an `ant auth login` profile. It is preferred for local development and avoids a hardcoded key.

**Provisioning.** Under the `ant apply` workflow, the CLI handles the control plane (create and update), and your code handles the data plane (sessions started with the stored agent ID). If you take the exception, the production create call belongs in setup rather than in the request path.

**Overrides.** Passing `agent_with_overrides` in the `agent` field of `sessions.create` changes those settings for that single session only.

**Unknown bindings.** This one has no exception. A class, method, namespace or field you have not seen in TypeScript is looked up in the TypeScript SDK repository or the relevant docs page, never inferred from a cURL request or from an SDK for another language.